**Reviewing a pull request that adds Claude file uploads. Which eligibility labels come with the new route?**

*A colleague's change starts storing documents with Anthropic instead of sending them inline. I'd like to note in the review what data handling applies.*

The route is `/v1/files`, which is the endpoint of the Files API, the Claude Platform feature for uploading a file once and reusing it by `file_id`. That endpoint carries two data handling labels, and they read the same. For zero data retention, its status is "Not eligible". For HIPAA, its status is also "Not eligible". The zero data retention status comes with one detail worth copying into your review: files are retained until someone explicitly deletes them or they reach their configured expiration.